The parcel-locker vendor serving an apartment complex identifies clients by a custom header, `X-Api-Key`. The developer wants the stored key to win even if Claude's request already has a header with that name.

The `bearer` credential type in the Claude Tag API (beta, Claude Enterprise organizations only) does this: it adds HTTP headers to Claude's request and replaces any that share a name. Its `headers` field lists objects, each with a required `name` and a required, secret `value`. This goes in the Bundle credential's `auth`:

```json
{
  "type": "bearer",
  "headers": [{"name": "X-Api-Key", "value": "YOUR_KEY"}]
}
```

Case is ignored in names, and a credential can't repeat a name, so `X-Api-Key` and `x-api-key` can't both be listed. Claude Tag also removes any `Authorization` header Claude sent on a matching request.